Projects in Claude Cowork group related tasks into a workspace of their own. According to Anthropic's Claude Cowork product guide, that workspace holds four things: files, context, instructions and memory. All four persist across sessions, so they are still in place when the user comes back to the related tasks in a later session.